**Briefing: using the commercial-legal plugin without a law license**

*What is available.* The commercial-legal plugin in anthropics/claude-for-legal gives non-lawyers every feature: research, review, drafting and tracking. Its setup skill, cold-start-interview, instructs Claude to say so once during setup and to leave the notice off later outputs.

*What changes.* Two things work differently.

- Results are presented as research for an attorney to review. A verdict like "GREEN — sign it" is replaced by findings and the questions to ask before signing.
- The plugin stops ahead of steps that carry legal consequences, which the skill lists as signing a contract, sending redlines to a counterparty, and accepting or declining a renewal. It asks whether the user has reviewed the step with an attorney and assembles a short brief so that the conversation is fast.

*The skill's reasoning.* The script says "This isn't a disclaimer." It describes research, organization and structure as the plugin's strengths, and licensed legal judgment about a specific situation as something a tool can't give. It adds: "A few hours of a lawyer's time at the right moment is usually cheaper than the mistake."

*Finding a lawyer.* Users without regular attorney access are advised to contact their professional regulator, because most offer a lawyer referral service as the fastest starting point.

| Place | Body named |
|---|---|
| US | State bar |
| England & Wales | SRA/Bar Standards Board |
| Scotland, Northern Ireland, Ireland, Canada, Australia | Law Society |
| Elsewhere | The jurisdiction's equivalent |

Many offer an initial consultation free or at low cost. Small businesses can try local law school clinics and equivalents such as SCORE mentors in the US. Individuals can turn to legal aid organizations, which cover many practice areas.